**Worked example: an administrator turns on directory sync, then checks the result**

At 09:00 an administrator of a Claude Enterprise organization switches on Directory sync (SCIM). A minute later a colleague wants to confirm the change through the Claude Compliance API, using a Compliance Access Key for the parent organization that holds the `read:compliance_org_data` scope:

```bash
curl --fail-with-body -sS \
  "https://api.anthropic.com/v1/compliance/organizations/91012d09-e48b-438e-a489-1bebfd8fa6f9/security_posture" \
  -H "x-api-key: $ANTHROPIC_COMPLIANCE_ACCESS_KEY" \
  -H "anthropic-version: 2026-10-21"
```

This endpoint returns Security posture results, with an entry for most of the organization's security controls. Suppose `evaluated_at` reads about 09:01, yet the `directory_sync_enabled` entry still has a `current_value` of `"Off"`.

**Reading the timestamp.** The endpoint evaluates all controls during the call, and `evaluated_at` records when that happened. The 09:01 value is therefore the time of this request's own evaluation.

**Reading the old value.** A fresh evaluation can still miss a very recent edit: a change from the last few minutes might not show. One minute after the switch, `"Off"` does not prove that the change failed. The colleague waits and sends the request again.

**What the two calls leave behind.** Both requests passed the key, scope, and version checks and carried no query parameter, so each one records a single `compliance_api_accessed` activity. The same would hold with a key for a single organization on Claude Enterprise. In each activity, `url` names the organization that was read, here `91012d09-e48b-438e-a489-1bebfd8fa6f9`. Since the colleague used a key for the parent organization, `organization_uuid` is `null` in both activities, and `url` is the field that tells which organization was checked.